**Two archive endpoints, two scopes: a study passage on Claude Managed Agents vaults**

Claude Managed Agents (beta) arranges stored authentication in two levels. The vault represents an end user, and the credentials inside it represent that user's access to individual services. Each level has its own archive endpoint:

```
POST /v1/vaults/{id}/archive
POST /v1/vaults/{id}/credentials/{cred_id}/archive
```

The longer path names one credential, and its effect is to purge that credential's secret payload. The shorter path names the vault and reaches everything under it. All contained credentials are archived, their secrets are purged, and the records are retained for auditing. No loop over the credentials is needed beforehand.

Webhook subscribers can observe the difference. Archiving one credential produces a `vault_credential.archived` event. Archiving a vault produces `vault.archived` together with a `vault_credential.archived` event for each underlying credential.

Selecting the right target often starts with a list call. Lists of vaults and lists of credentials are paginated and ordered newest first, so a vault created long ago may sit on a later page. A script that reads only the first page can miss the oldest records, which are often the ones a cleanup is after.

**Exercise.** A vault holds three credentials, and a developer archives the vault. How many `vault_credential.archived` events are emitted, and how many secrets remain?

**Answer.** Three events are emitted, one per credential, in addition to `vault.archived`. No secrets remain, while the records are kept. Had the developer used delete, a hard delete, the record would not have been retained.